A designer hands finished mockups to engineers and waits for them to become working screens. Her team also has a phone app it would like to bring to televisions, and she asks whether any of that translation can be automated.

Spotify has reported doing both. On Office Hours, Boris Cherny asked Niklas Gustavsson, Spotify's Chief Architect and VP of Engineering, whether Spotify's agent only builds code or also opens the iOS simulator and starts the app. Gustavsson answered that Spotify has cases where it integrates the simulator and Claude to automate things like going directly from designs in Figma to UI implementations. Spotify has been using that approach to port, for example, its TV apps from its iOS apps. He called it "a very effective way for us to work."